Yasmin Vargas finished setting up the SonarQube plugin from SonarSource yesterday, and today she wants to know how to ask it things while working with Claude. She has two options. She can type slash commands, for example:

```
/sonarqube:quality-gate
```

which checks her project's quality gates. Or she can write a natural request in plain English. SonarSource's examples include "analyze my code for issues," "show open SonarQube findings," and "check my coverage." The first asks for an analysis, the second lists existing findings, and the third reports test coverage. Both styles become available once setup with `/sonarqube:integrate` is complete, so Yasmin can pick whichever suits the moment, a short command for a quick gate check or a sentence when she is already describing a task.